`claude remote-control`, the Claude Code command that starts the Remote Control server, handled flag order differently before v2.1.248. In those earlier versions, when a global `claude` flag came first, ahead of the `remote-control` verb, the command didn't accept its own flags. It failed with an `unknown option` error. That description applies only to versions of Claude Code older than v2.1.248.